**Q: My understanding is that once I link my bank to Personal Finance in Claude, I can tell Claude to shift cash between accounts or put some into investments. Is that how it works?**

That isn't how it works. Access in Personal Finance in Claude is read-only, and Anthropic states that because of this, Personal Finance "can't move, manage, or invest your money." The feature, announced in beta on November 5, 2026, connects to your bank and card accounts so that Claude can answer questions from your balances and transactions. Claude can look at those figures and tell you about them, for instance by adding up spending across accounts, but it cannot carry out a transfer or make an investment through Personal Finance.